The Rust Analyzer LSP plugin, which connects the official Rust language server to Claude Code, delivers features that its marketplace listing calls IDE-quality. Four are named: go-to-definition, find-all-references, intelligent code completion, and real-time diagnostics. The diagnostics come from two tools, rustc and clippy.